**Are `/v1/organizations/tunnels` still the endpoints to use for MCP tunnels?**

*I've been managing our MCP tunnels with the Admin API at `/v1/organizations/tunnels`. A colleague mentioned `/v1/tunnels`. Isn't the Admin API the current way? Or has it been switched off?*

It is no longer the current way, but it hasn't been switched off. The Claude Tunnels API, with endpoints such as `/v1/tunnels/{tunnel_id}/archive`, supersedes the Admin API endpoints at `/v1/organizations/tunnels`. The older endpoints remain available during a migration window, which gives you time to move your scripts over. When you migrate, add the `anthropic-beta: mcp-tunnels-2026-06-22` header, which the Tunnels API requires. Note that the newer API is in research preview and may change without a deprecation period.